Build files often reveal which toolchain an agent needs, and several are covered in `cloud` environments of Claude Managed Agents (beta). A Cargo project compiles with Rust's stable toolchain, provided through rustup. Code organized as Go modules runs on Go 1.27. A Ninja, CMake or make build of C or C++ can use either of two compilers, Clang or GCC 13. Java projects on Gradle or Maven build against OpenJDK 21 in the same Anthropic-managed sandbox.